A platform developer at a research tools startup needs her Java service to record a policy statement on a user's profile and, later, to take it back. She is unsure which beta value the call needs and how a withdrawal is expressed.

The field is `policy_attestations` on beta user profiles, added in version 3.18.0 of the Anthropic Java SDK on 2026-12-07. As introduced in that release, both reading and writing it required passing the beta value `platform-efs-attestation-2026-11-05`. The beta user profiles resource no longer sent a beta value by default, so she has to pass this one herself. Each value in `policy_attestations` was an object, or null to withdraw it.

The eligibility list methods (list, retrieve and download) worked differently: they sent that beta value themselves.